**Live artifacts from Claude Cowork**

Live artifacts are the artifacts that were made in Claude Cowork before August 19, 2026. An artifact is something Claude makes for you to put in front of someone, such as a document, dashboard, or small interactive tool. Live artifacts keep working, but they come with one restriction: you can't edit them in place.